**Q: I run training for local shop owners, and my hunch is that getting them to actually build something, with a helper close by, is what makes AI click. Did Anthropic see the same thing on its small business tour?**

Yes. Lina Ochman, Anthropic's Head of U.S. SMB, wrote on September 10, 2026 that what closed the AI fluency gap on the Claude SMB Tour was time on the keyboard with someone nearby to help. AI fluency here means the ability to understand and use AI well. Once owners built their first workflow, she reported, they felt empowered to keep building and, in turn, to deploy production agents. For most, a few hours of guided practice was enough to move beyond using a chatbot and run multi-step tasks.